Tired of minor comments and remarks about lockfiles, Jonas added "keep it to five small remarks and ignore lockfiles" to the guidance file that his team shares with Claude Code. The comments kept arriving.

He wrote those instructions in a skill's `SKILL.md`, which the root `REVIEW.md` includes for Claude Code's Code Review. Code Review doesn't accept a skill's text as the reason to exclude findings or to cap Nits, its minor comments. Such instructions belong in `REVIEW.md` or in a file beside it:

```markdown
# Review instructions

Report at most five Nits per review.

## Do not report

- Any `*.lock` file

@.claude/skills/api-review/SKILL.md
```

Jonas merges this into the default branch and keeps that branch protected. A review honors exclusions and Nit caps from the root file when it reads the copy on a protected default branch.